A member's earlier Always allow choice for a write tool in Claude's Microsoft 365 connector can come back into force. This matters in Team and Enterprise organizations where a limit kept users from choosing Always allow for 11 Outlook, Calendar, and Teams tools. Once the limit ends for a tool that an admin has set to Always allow, the old choice can take effect right away, so Claude can stop asking that member. Everyone else is still asked by default, outside "Automatically approve" mode, until they choose Always allow.